**Q: Is there a rule for how Anthropic SDK spans name their ID attributes? I'd rather not memorize a list.**

There is. Every Anthropic SDK OpenTelemetry span for a request carries string attributes of the form `anthropic.<resource>.id`: one for each ID in the request's path, plus one for the ID of an object that the method creates. The resource name is taken from the path and put in the singular.

For example, `GET /v1/sessions/{session_id}/threads/{thread_id}` has two IDs in its path, so its SDK span has `anthropic.session.id` and `anthropic.session.thread.id`. A method that creates something, such as `POST /v1/sessions`, records the new object's ID, which here is `anthropic.session.id`.